# Questions about monitoring a session in the Claude Agent SDK for TypeScript

**Why does a `tool_progress` message name a hook event in place of a tool?**
It is the heartbeat that version 0.3.323 added. While a turn waits on long-running hooks, the message is sent periodically with the hook event in `tool_name`.

**How can a monitor tell these heartbeats from ordinary tool progress?**
Their `tool_use_id` starts with `hook-`. The `parent_tool_use_id` is a poor key, since it may not name any tool call.

**How does a host learn that a `PreToolUse` hook gave no decision?**
Version 0.3.325 introduced the tag `hook_no_verdict` on a `system/informational` warning. It covers a hook that can't run, can't answer or times out, and that has not refused its tool call.

**Can subagent progress summaries be switched off when the code enables them?**
Yes. Setting `CLAUDE_CODE_DISABLE_AGENT_PROGRESS_SUMMARIES` to `1` turns them off even when `agentProgressSummaries` is `true`. The variable was listed with release 0.3.323 and had been available since 0.3.318.

**A startup check on `init.plugin_errors` fails, but the plugin works a little later. What happened?**
From 0.3.323 the list also held load errors of plugins that managed settings enable, and the check can run before the background install has finished. `CLAUDE_CODE_SYNC_PLUGIN_INSTALL=1` waits for the install, so a monitor that treats any entry as a failure should run with it set.